**Q: I stopped a /math-proof:siege run and want to restart it with MAX_ROUNDS=8 to finish sooner. The new value takes over on resume, doesn't it?**

It doesn't. In the math-proof plugin's `/math-proof:siege` skill, the settings recorded in `DIR/state.md` (DIR being the run directory) govern a resumed run, even when the invoking message gives different ones. You get a one-line notice saying so, and the run continues instead of stopping. That file is written at setup and records the protocol name (math-proof siege), the seven settings with the values in force, and the current phase, which starts as "phase: round 1 plan, attempt 1". The seven are ESC_ROUND, WAVE, WAVE_DEEP, MAX_ROUNDS, MIN_ROUNDS, REFINE_STEPS and MAX_COMMIT, and any that the original message overrode are marked.